`broker`, one of the values of the Claude Desktop on 3P key `inferenceFoundryAuthFlow`, hands Entra ID sign-in for the Foundry provider to the operating system's identity broker. That is Web Account Manager on Windows and Company Portal on macOS; the value does not work on Linux. It can satisfy Conditional Access device policies and token-protection policies. Redirect URIs have to be added to the Entra ID application registration for it.